When the Claude Code sandbox's network proxy refuses a connection or request from a Bash or PowerShell command, the telemetry sign is a `sandbox_violation_count` attribute that exists and has a value other than `"0"`. When a hook blocks a result or a turn end, the sign is a `category` of `"hook_review"`, read with `hook_event` and, for a tool call, `tool_use_id`. Both rules work only for sessions on v2.1.307 through v2.1.311 that still send the OpenTelemetry event they query, `safety_event`.